# How to keep a file that Claude saved to the scratchpad in Claude Code

Suppose Claude wrote a data-migration helper during a Claude Code session and said that it put the script "in the scratchpad". The scratchpad is a directory belonging to that one session. Claude uses it in place of `/tmp` for helper scripts, drafts and intermediate results, and it needs no permission prompt to create, edit or read files there. These steps make the script permanent.

**1. Find the directory.** Ask Claude for the exact path:

```text
What is the full path of this session's scratchpad?
```

If you're automating instead, a hook (a script that Claude Code runs at a specific point in a session) receives the current session's path in the `scratchpad_dir` field.

**2. Move the file into the project.** Asking Claude is enough:

```text
Move the migration helper from the scratchpad into scripts/ in this project.
```

**3. Do it before the file disappears.** Two things can remove scratchpad contents:

* Claude Code's retention sweep, the age-based cleanup controlled by `cleanupPeriodDays`. Scratchpad files last as long as the session's transcript, and the sweep deletes both together.
* Your operating system. The scratchpad sits under the system temp location, which the OS can clear, for example on restart.

One command doesn't affect it. `claude purge` deletes the state that Claude Code holds for a project, but it doesn't touch the temp directory, so it isn't a way to clear out scratchpad files.